The Zoom Phone skill in the partner-built Zoom plugin for Claude, kept in Anthropic's `knowledge-work-plugins` GitHub repository, includes a file titled "Zoom Phone High-Level Scenarios". It lists eight Zoom Phone integration patterns: a Smart Embed CRM softphone, click-to-call from a lead table, SMS follow-up automation, a call disposition and notes pipeline, a real-time supervisor dashboard, call history modernization, call handling admin automation, and a blended Phone + Contact Center journey. CRM stands for customer relationship management. The file's path is `partner-built/zoom-plugin/skills/phone/scenarios/high-level-scenarios.md`.